`as-tool` is the verdict that the audit in Anthropic's single-agent-loop-kit gives a subagent that should keep its own context and whose job fits one bounded call, done from one brief. The main agent calls it like any other tool, gets a structured result, and keeps the conversation. The verdict holds even when the subagent is already reached through a tool call today. It means the subagent stays, with a structured result and no voice of its own.